A marketing copy tool has an agent's drafts scored by a grader, and the developer hopes to show the verdict straight from the notification that grading finished. Printing the body reveals little more than a type and some IDs.

Claude Managed Agents webhook payloads are thin on purpose: event type plus resource IDs. The body does not include `outcome_evaluations`, `stop_reason` or credential secrets. On receipt, the handler fetches the resource for its current state, as in this Python SDK branch:

```python
match data.type:
    case "session.outcome_evaluation_ended":
        session = client.beta.sessions.retrieve(data.session_id)
```

`stop_reason` needs a different route, because the session object has no such field. After a `session.status_idled` webhook, list the session's events and read `stop_reason` on the latest `session.status_idle` event. A value of `budget_reached` means that further `user.message` events return a 400 until the budget is changed or removed.